A string entry in the `dependencies` array of a Claude Code plugin's `.claude-plugin/plugin.json` names another plugin that yours relies on. It has two forms. The plugin name alone, such as `"audit-logger"`, is the first. The second is `"name@marketplace"`, which resolves the plugin in another marketplace, subject to the cross-marketplace allowlist. With a bare string, your plugin accepts any version of the dependency.

```json
{
  "name": "deploy-kit",
  "dependencies": ["audit-logger"]
}
```